The Managed Agents MCP server quickstart (`managed-agents/mcp-server-typescript` in Anthropic's claude-quickstarts) does not create agents. It drives the agents that already exist in the workspace. Those are created and updated with the `ant` CLI, the Console, or another quickstart's `./agents/setup.sh`, such as the one in `../slack` or `../chat-sdk`. The server needs just one resource, an environment, because `sessions.create` takes an `environment_id`. The file `environment.yaml` defines that environment.